**`$ANTHROPIC_BASE_URL` versus `https://api.anthropic.com`**

`$ANTHROPIC_BASE_URL` is the address that requests to your self-hosted Claude Managed Agents server should use. When you follow a documentation example, such as one for archiving a session or listing its events, direct it there instead of `https://api.anthropic.com`. A request left pointing at the Anthropic address sends your token or your server's key to Anthropic.